**We want a role for our staff to read transcripts in the EFS bucket. Any naming traps before I create it?**

There is one: leave `anthropic-efs-` out of both the role's name and its path. The policy on a customer-held S3 bucket for Enterprise Frontier Safeguards (EFS) has two statements that deny `s3:*` on the bucket and its objects based on the caller's ARN.

`OnlyThisStacksAnthropicRoles` refuses any `role/anthropic-efs-*` unless it matches `anthropic-efs-${RoleDigest}-*` in the bucket's own AWS account. RoleDigest is the 20-character value in this stack's role names. `NoAnthropicRoleUnderAPath` refuses any `role/*/anthropic-efs-*`.

A role called `anthropic-efs-transcript-viewer` would therefore be refused, and so would the same name placed under a path. A name like `transcript-viewer` matches neither pattern. The rule applies equally to the role that deploys the CloudFormation template.